The four competencies of the AI Fluency Framework, which are Delegation, Description, Discernment and Diligence, remain relevant regardless of how AI technology evolves. Claude Academy's AI Fluency for Students course lists this durability among the key takeaways of its lesson on the framework. The same lesson aims to help students explain why AI Fluency matters for their academic and professional future.